# Decision guide: piping text into Claude Code

The right command for sending text to the `claude` CLI depends on whether you want an interactive session and on your operating system.

**You want a printed reply, for example in a script.** Add `-p` (`--print`) and supply the prompt as an argument or through stdin:

```bash
claude -p "your question"
echo "your question" | claude -p
```

Supply one or the other. With `-p`, no prompt, and nothing piped, Claude Code reports `Error: Input must be provided either through stdin or as a prompt argument when using --print`.

**You want that reply within an earlier conversation.** The `-p` flag works alongside `--continue` and `--resume <session-id>`. On Windows:

```text
type notes.md | claude -p --continue
```

**You want an interactive session that opens with piped text, on macOS or Linux.** Pipe into `claude` without `-p`. The piped text becomes your first prompt, and Claude Code reads the keyboard through `/dev/tty`. If `/dev/tty` can't be opened, you get the `Claude Code can't read the keyboard here` message, with `/dev/tty` named in its first line.

**You want the same thing on Windows.** It isn't available, because Claude Code on Windows can't fall back to the console for input yet. With stdin piped or redirected and no `-p`, it prints `Claude Code can't read the keyboard here` to stderr and exits with code 1. Either run `claude` directly in Windows Terminal, PowerShell, or Command Prompt with its input untouched, or add `-p` and accept a non-interactive reply.

**You are on a version before v2.1.287.** Those versions started the interface where newer ones print the keyboard message. The result was an empty screen or a failure whose text included `Raw mode is not supported`.